What should reviewers report when a Safety Case is a violation but none of the case's categories describes it? Enterprise Frontier Safeguards (beta) accepts `other` for that situation. Otherwise the values come from the categories that the Safety Case itself lists, such as `cyber`. A `violation` finding needs at least one confirmed category and at most four, with no repeats. A `no_violation` finding carries none, as an empty list or an absent field. In the response file that your team writes to Anthropic, these values go in `policy_categories`.